**Saved chats that move to a different account**

A small game studio is handing its companion-character service to a publisher, which has a separate, unlinked Claude account. Players' saved dialogues will be exported and continued from there. The service recently moved from Claude Sonnet 4.5 to Claude Sonnet 5.6.

The handover would cost those dialogues their saved reasoning. Thinking blocks, which hold the reasoning inside a conversation, are tied to an account on Claude Sonnet 5.6. They work in the account that produced them or in a linked account. Sent from any other account, they are dropped by the API.

To keep the reasoning, the studio should record which account each dialogue came from and replay it through that original account. This restriction is new for code migrating from Claude Sonnet 5, Claude Sonnet 4.6, Claude Sonnet 4.5, Claude Sonnet 4 or Claude Haiku 4.5.